Airwallex is a plugin listed in the Claude marketplace on claude.com. Its listing carries the tagline "Manage global finances" and describes the plugin as a way to bring Airwallex's global financial capabilities to Claude. The same page offers an "Add to Claude" link and names the tools the plugin provides, among them `get_account_balances`, `create_billing_invoice` and `create_payment_link`.